**I'm new to Claude Managed Agents. If I add my own tool, I assume Claude executes it for me like it does bash. Where do I upload the code?**

That assumption is off: Claude doesn't run custom tools. In Managed Agents (beta), a custom tool is the counterpart of a user-defined client tool in the Messages API. Your job is to specify which operations exist and what they return, while Claude decides when to call them and how. During a session the flow has three steps. Claude emits a structured request for the tool, your own code carries out the operation, and you send the result back to the session. Claude then uses that result to continue the task.